Ingrid keeps the internal list of developer tools at a game studio, and each entry needs an author and a version. A programmer has asked her to add the plugin that gives Claude Code a seven-phase workflow for building features, started with `/feature-dev`.

The plugin is the Feature Development Plugin, known as feature-dev, and it lives in the `plugins/feature-dev` folder of the anthropics/claude-plugins-official repository on GitHub. Its README names the author as Sid Bidasaria, with the address sbidasaria@anthropic.com, and lists the version as 1.0.1. The repository's `/plugins` directory holds plugins developed and maintained by Anthropic, as opposed to `/external_plugins`, which includes third-party ones. Ingrid records the entry as feature-dev, version 1.0.1, written by Sid Bidasaria, from Anthropic's claude-plugins-official repository.